**Q: When is `max` actually worth it on Claude Mythos 5.2?**

Rarely. On both Claude Mythos 5.2 and Claude Fable 5.2, `max` is the highest level of the effort parameter, which governs how many tokens the model spends. Reserve it for two situations: measuring the model's ceiling, and the rare task where time and tokens don't matter. At `max`, these models optimize for capability without regard to token cost. They run slower and cost more than at `xhigh`, the next level down, often for only a small gain. For regular work, start at `high` and step up to `xhigh` only for the hardest long-running coding and agentic jobs where you've measured an improvement.